**Production is pinned to an older `ant` CLI that knows nothing about signing Claude Enterprise members out. Upgrading takes weeks of approvals. Any workaround?**

Call the Admin API over plain HTTP. When your version of the `ant` CLI or the SDK lacks this beta endpoint, send a `POST` with no body and add the beta header yourself:

```http
POST https://api.anthropic.com/v1/organizations/users/user_01AbCdEfGhIjKlMnOpQrSt/sign_out
anthropic-beta: admin-user-sign-out-2026-10-08
```

Replace the ID in the path with the member's `id`. You also have to supply what the CLI normally sends: the `anthropic-version` header and your Enterprise Admin API key, which needs the `write:members` scope. If the `anthropic-beta` header is left out, the request returns 400, and the error message names the value that is missing.